**Rebuilding a workflow run from telemetry**

Piecing together what happened during a workflow run in Claude Code became possible from OpenTelemetry (OTel) data with the release of July 6, 2026, version 2.1.202. From that version, telemetry coming from agents spawned by a workflow carried two additional attributes for this reconstruction. The attributes to look for are `workflow.run_id` and `workflow.name`.